**Three decisions better asked than passed as arguments**

Picking an architecture pattern, a technology stack or a deployment strategy calls for explanation, so a question suits these decisions better than a slash command argument does. That is the position of the plugin-dev plugin's command-development skill in anthropics/claude-plugins-official. In its example Claude Code command, the project name still comes from the positional argument `$1`, while the three explained decisions are made through questions whose options each carry a label and a description. The tool that asks those questions is AskUserQuestion.